**`time_limit` and the 1 second label wait (Inference hooks)**

`time_limit` is the `reason` given when Anthropic's read of an upload's Microsoft Purview sensitivity labels runs out of time. The wait is 1 second, and the file frame then contains:

```json
"sensitivity_labels": {
  "type": "not_checked",
  "reason": "time_limit"
}
```

`not_checked` has two more named reasons. `failed` covers a read that failed, that Anthropic skipped, or whose answer Anthropic couldn't rely on. `not_supported` means the upload route doesn't read labels. File frames come from file checks, a beta feature of Inference hooks for Claude Enterprise organizations.